When requests start to return 401 during admin work on a Claude Console organization with the `ant` CLI, the fix has two stages. Start by repeating `export ANTHROPIC_AUTH_TOKEN=$(ant auth print-credentials --profile admin --access-token)`, since an expired token gets replaced by that command. Should the errors persist, repeat your earlier `ant auth login` command unchanged and follow it with another export. These manual steps are needed because the `org:admin` token has a short life and isn't refreshed while it sits in `ANTHROPIC_AUTH_TOKEN`.